A spreadsheet add-in that explains formulas runs on Claude Opus 5. Most of its requests leave the depth of reasoning at whatever the model picks by default, and a "quick answer" button asks for a speedier response.

Moving this Messages API code to Claude Opus 5.6 affects both. The default effort is lower than on Claude Opus 5, so set the effort level explicitly. That step applies from Claude Opus 5, 4.8, 4.7, 4.6, 4.5, Claude Sonnet 5.5, or Claude Sonnet 5. A given level doesn't mean the same amount of thinking on every model, so begin at `medium` and compare quality, cost, and latency on real formulas.

The button uses fast mode. Code coming from Claude Opus 5.5, 5, or 4.6 should check every request that asks for fast mode before switching to `claude-opus-5-6`.